Vibe Prospecting, according to its own listing in the Claude marketplace, "provides fresh and compliant B2B data through a complete enrichment hub." B2B stands for business-to-business, and the data concerns companies and professionals that users search for from a Claude chat. The words "fresh", "compliant" and "complete" are the listing's own description of the plugin.